**Fetching, querying, publishing and versioning Sanity documents from Claude**

Retrieving a document, querying documents, publishing them, discarding drafts and creating a version each have a correspondingly named tool available to Claude: `get_document`, `query_documents`, `publish_documents`, `discard_drafts` and `create_version`. All five come from the tool list of the Sanity connector in the Claude marketplace, whose stated purpose is to let users create, query and manage structured Sanity content directly from Claude.